"It remembers everything fine on my machine," says Ben, whose small database helper runs as a local process and keeps an open transaction in memory between calls. He takes that as proof that the protocol looks after his state.

SEP-2567, a Final Model Context Protocol (MCP) proposal created 2026-03-11, offers a different reading. It observes that servers which seem to use session state successfully are usually stdio servers relying on process lifetime. The state survives because the process is still running, which is a property of the transport and not of the protocol.

For state such as a database transaction, the proposal describes explicit state handles: one tool creates the state and returns an ID, and the model passes that ID on later calls. Its example is `create_basket()` returning a `basket_id`. SEP-2567 removes sessions, and the current MCP specification gives the authoritative requirements.